**The path of a work item through a spawn script**

Self-hosted Claude Managed Agents (beta) can run each session in a fresh sandbox on any platform by means of a spawn script. Three parties take part: a poller on the host, your script, and a worker inside the sandbox.

The poller comes first. It claims work and invokes the script one time per work item:

```bash
ant beta:worker poll --on-work ./spawn.sh
```

Information reaches the script over two channels. The environment carries four variables set by the poller: `ANTHROPIC_WORK_ID`, `ANTHROPIC_ENVIRONMENT_ID`, `ANTHROPIC_SESSION_ID` and `ANTHROPIC_ENVIRONMENT_KEY`. A fifth, `ANTHROPIC_BASE_URL`, is present only when you set it on the poller's host. Standard input carries the claimed work item as JSON. The item's secret, a credential that Anthropic issues for that session, comes from there:

```bash
ANTHROPIC_WORK_SECRET="$(jq -r '.secret // empty')"
export ANTHROPIC_WORK_SECRET
```

Because of that line, `jq` must be installed on the poller host. The script then launches a sandbox for this one session, forwarding the secret and keeping the environment key on the host.

The worker takes over last. The sandbox image has the `ant` CLI installed, and its Dockerfile ends as follows:

```dockerfile
WORKDIR /workspace
VOLUME /workspace
ENTRYPOINT ["ant", "beta:worker", "run"]
```

At startup the sandbox reads the session details from environment variables. It handles that session and then exits. The base image has to provide `/bin/bash`. `curl` plays a part only in the build, where it downloads `ant`.